Months ago, a systems administrator at a university press pushed policy settings to every staff laptop to hold back add-ons in Claude Desktop. Now the press's Owner wants to pick approved extensions inside the app, and the administrator wonders whether the old settings will interfere.

They can. Enterprise policy controls configured at the user-machine level override the in-app desktop extension allowlist, the list of permitted extensions that Owners and Primary Owners of Team and Enterprise plans manage. The administrator should check two settings on the machines, `isDesktopExtensionDirectoryEnabled` and `isDesktopExtensionEnabled`, and make sure that neither one is set to "false". With both clear of that value, the allowlist can populate the available registry of extensions.